**Q: I think of Resend as a sending service, so I figured its Claude connector is outbound only. A customer emailed us with an attachment, and I'm guessing the agent can't see it?**

The Resend connector in the Claude marketplace handles inbound mail too. Its Received Emails capability lets an AI agent list the inbound emails that have arrived and read them. Attachments on those messages are covered as well: the agent can list the attachments of a received email and download them. In your case, you could ask the agent to list the received emails, read the customer's message, and then list and download the file that came with it.